**Seeing which plugins, skills and commands a session has**

To confirm that a plugin loaded in a Claude Agent SDK session, read the lists of plugins, skills and slash commands that the session reports. The access pattern differs by language. Python code calls `message.data.get()` with the keys `'plugins'`, `'skills'` and `'slash_commands'` on a `SystemMessage`, while TypeScript code reads properties of those names directly from a message whose `type` is `"system"`. In both languages the message to look for has the subtype `init`.

```python
if isinstance(message, SystemMessage) and message.subtype == "init":
    print(f"Loaded plugins: {message.data.get('plugins')}")
    print(f"Available skills: {message.data.get('skills')}")
    print(f"Available commands: {message.data.get('slash_commands')}")
```

```typescript
if (message.type === "system" && message.subtype === "init") {
  console.log("Loaded plugins:", message.plugins);
  console.log("Available skills:", message.skills);
  console.log("Available commands:", message.slash_commands);
}
```